**Worked Example: From an Image Folder to Evaluated Predictions with the FiftyOne Plugin**

Suppose an engineer has a local folder of labeled images and wants to prepare it for training and test a detection model on it. The engineer has installed the FiftyOne plugin from the Claude plugin marketplace and has the FiftyOne MCP Server (`fiftyone-mcp`) running, which dataset operations require. Each step is a natural-language request, taken from the example prompts in the plugin's listing.

**Step 1: Import.** The engineer asks, "Import my dataset from /path/to/data into FiftyOne". The plugin's core data skills import from local directories or from Hugging Face Hub, with support for COCO, YOLO, VOC, KITTI and more.

**Step 2: Curate.** The next request is "Curate my dataset for training". The core data skills include an 8-phase dataset curation pipeline. Its coverage includes quality checks, duplicate removal, class balance analysis, annotation audits and train/val/test splitting.

**Step 3: Run a model.** The engineer types, "Run object detection on my dataset using a Zoo model". The plugin's model skills run Zoo models for three tasks: detection, classification and segmentation. This example uses detection.

**Step 4: Evaluate.** The prompt "Evaluate my model predictions against ground truth" moves to measurement. The model skills evaluate results with mAP, precision, recall and confusion matrices.

**Step 5: Export.** If the dataset is needed elsewhere, the core data skills can export it to popular formats.